**Timeline: how the re:Invent 2025 demo agent builds an application**

The GitHub repository anthropics/riv2025-long-horizon-coding-agent-demo holds an autonomous agent system that builds full-stack applications from GitHub issues. It was made for the AWS re:Invent 2025 demo and has since been archived, so it is no longer maintained. Its file prompts/BUILD_PLAN_TEMPLATE.md, which guides the writing of a project's BUILD_PLAN.md, states that the coding agent works in phases and lists them in this order.

**Phase 1.** The agent starts with the shared types, the definitions used by both frontend and backend, and puts up a frontend scaffold built with React, Vite and Tailwind.

**Phase 2a.** Backend work begins with the CDK infrastructure, meaning the AWS resources defined in code, along with stub Lambda handlers. The agent then commits and pushes.

**Phase 2b.** At this point the agent waits for the CI/CD deployment. Only after that wait does it implement the full handlers.

**Phase 3.** The agent wires `VITE_API_URL` into the frontend and connects it to the live API.

**Phase 4.** The last phase polishes the UI, writes tests and ends with the final commit.

The numbering runs from 1 to 4, but there are five steps, because the backend phase is divided at the point of deployment. The template places this build order inside its guidance on implementation notes and follows it with an instruction to the plan's author: "Your implementation notes should align with this phased approach."